From a remote site office with a slow link, Jonas pushes a change to his construction company's Claude Code settings and gets HTTP 400. His wrapper script prints only the status number, so he cannot tell this failure from any other.

The Update Claude Code Managed Settings Configuration endpoint of the Claude API (`POST /v1/organizations/claude_code/managed_settings/configuration`) puts a specific code in `error.details.error_code` of the response body. Codes include `cmek_key_disabled` (400), `sandbox_egress_restricted` (403) and `request_body_timeout` (400), and general HTTP errors can also occur.

Once Jonas logs that field, he sees `request_body_timeout`: the body did not finish arriving in time, so nothing was done. He should send a smaller body or use a faster connection. The Claude Code Managed Settings API is in beta for Claude Enterprise organizations only and requires `anthropic-beta: ce-claude-code-managed-settings-2026-10-06`.